Comparing peak output against the limit on output tokens per minute (OTPM) is possible in the Claude Console, where each hour's maximum OTPM for a chosen model is drawn next to the OTPM rate limit currently in effect. Developer, Billing, and Admin users reach this comparison through the Usage page at platform.claude.com/usage, under the chart title "Rate Limit Use - Output Tokens".